The founder of a company that sells subscription software to other businesses has hired an adviser to explore a sale. His first question is simple: who might buy us? The adviser wants a broad set of candidates of two kinds, strategic buyers (operating companies) and financial buyers (investors).

Buyer List, one of the uses of the Investment Banking plugin for Claude, addresses this task by building a universe of strategic and financial buyers for a company, where "universe" means the full set of candidates. The example prompt on the plugin's Claude marketplace listing matches the founder's business: "Build a universe of strategic and financial buyers for a B2B SaaS company". B2B SaaS stands for business-to-business software as a service. With the Investment Banking plugin added to Claude, the adviser can enter that prompt, which asks for both kinds of buyer in one request.